Sprint planning at a property-management software company has one open ticket: turn the prototype that splits code audits among Claude agents into something the whole team relies on. Nobody knows how to size it.

The prototype is Anthropic's orchestration mode example for the Claude API, whose Python version runs `claude-opus-5-6` and fans tasks out to parallel subagents. It is kept small on purpose. A harness (the program around the model) meant for real workloads typically adds three things:

- **Sandboxed orchestration scripts:** the model writes a short program that runs in an isolated interpreter, instead of supplying only a flat subtask list.
- **Durable journaling:** the local JSON file gives way to a store that survives restarts and tolerates concurrent writers across machines.
- **Budget enforcement:** a session-wide subagent count with a hard cap protects the quota.

The example's bash tool is unsandboxed too, and needs sandboxing before use beyond local experimentation.